Priya manages laptops for an architecture firm. Her team has packaged some in-house add-ons for Claude Desktop, and she has been walking from desk to desk to copy them onto each machine. The firm already pushes Claude Desktop's configuration through its device management (MDM) tool, with the app running on the firm's own inference provider, a setup called Claude Desktop on 3P.

These add-ons are organization plugins, and the MDM rollout includes an optional step for them. Priya pushes the plugin bundles to the org-plugins directory on each device, alongside the configuration profile that she already deploys. Claude Desktop picks up the plugins at its next launch, so an architect who already has the app open gets them after starting it again. A fleet that distributes no organization plugins skips this step entirely.